`get_weather` is the tool name that the Anthropic Java SDK produces from a tool class called `GetWeather`: it takes the simple class name and converts camel case to all-lowercase snake case. Claude's tool calls carry the converted name, and `toolUseBlock.name()` on a beta `BetaToolUseBlock` returns it, so dispatch code compares against that string:

```java
if (!"get_weather".equals(toolUseBlock.name())) {
    throw new IllegalArgumentException("Unknown tool: " + toolUseBlock.name());
}
```

A `@JsonTypeName` annotation on the class replaces the derived name, and the SDK keeps its value exactly as written.